A community theater uses a scheduling assistant to plan each production. The stage manager asks how long it will take to prepare a cue sheet, a prop list, and a program, and the assistant, running on Claude Opus 5.6, replies with a duration far too short for her volunteers. The developer considers multiplying every estimate by a fixed number.

A prompt change addresses the actual cause. Time estimates from Claude Opus 5.6 usually assume that the model itself does the work. When people will carry out the tasks, the prompt should say so. The developer can add a line such as this to the Messages API request:

```text
Volunteers will do these tasks themselves. Estimate the time that people need.
```

The same check is worth including when reviewing other prompts during a move to Claude Opus 5.6.